# Worked example: planning around a seat-based Claude Enterprise renewal

A finance lead at a design firm is preparing next year's software budget. The firm's Claude Enterprise organization uses Standard and Premium seats, which means it is on the older seat-based Enterprise plan. She has three questions.

*Can the firm renew on the same terms?* It cannot keep the same billing model. Enterprise organizations with Standard and Premium seats are not able to continue seat-based billing past their next contract renewal. She checks the firm's contract for its renewal date and treats it as the last point at which seat-based billing can apply.

*Does the firm lose its usage credit options before then?* It keeps them. A seat-based Enterprise organization retains its usage credit options until it migrates to the current usage-based model, the one in which the seat fee covers access and usage is billed separately at API rates. For the months before migration, she budgets on the firm's existing arrangement.

*Who handles the switch if the firm wants to migrate?* There are two people she can turn to. One is the firm's Anthropic Contact. The other is Anthropic's Sales team, reachable at claude.com/contact-sales. She emails the Anthropic Contact to ask about moving to usage-based billing.

For the period after migration, her budget carries two lines for Claude: the seat fee for access, and a separate line for usage based on what the team actually consumes.